**Video SDK Reports tag (Zoom Video SDK API)**

Video SDK Reports is one of four tags in `video-sdk-api.md`, the Video SDK endpoint inventory in the rest-api skill of the partner-built Zoom plugin (repository anthropics/knowledge-work-plugins). The tag groups five operations. Every one of them is a GET request under `/videosdk/report/`, relative to the base URL `https://api.zoom.us/v2`:

```
GET /videosdk/report/cloud_recording
GET /videosdk/report/daily
GET /videosdk/report/operationlogs
GET /videosdk/report/telephone
GET /videosdk/report/webhook_logs
```

The file mirrors the official Zoom API Hub OpenAPI document for Video SDK.